**Asking Claude Code to watch for a server event**

Getting Claude to act when the main branch finishes building takes a short exchange at the Claude Code prompt. First ask Claude to list the events available from connected Model Context Protocol servers. Then pick one by name with a request like `Subscribe to build.finished for the main branch`. Claude Code shows a permission prompt, which you need to approve. The result is an MCP event subscription, part of a public beta that must be turned on, requires v2.1.345 or later, and should be used only with trusted servers.